**A teaching implementation of computer use on macOS**

Anthropic's GitHub repository anthropics/claude-quickstarts contains a project in the folder computer-use-best-practices, titled "Computer and Browser Use with Claude". Computer use here means that Claude operates a machine through tools that take screenshots and control the mouse and keyboard. The project is a reference implementation for instructional purposes only. A developer is expected to read it, understand it and modify it for a particular use case. It is not meant to be imported as a library or treated as a production-ready SDK.

The demo is focused and pedagogical, and it runs locally with no Docker. Its only target is macOS, because three of its parts are Mac-specific: the key handling, the `pyautogui` backend and `sandbox-exec`. A containerized or Linux variant is out of scope for the project.

Much of the code is laid out to be inspected. Every computer-use and browser-use tool that the model sees is fully specified in `computer_use/tools/`, where a reader finds the exact name, description and JSON schema that go into the API call. The `bash` and `python` tools are sandboxed through `sandbox-exec`, with the profile kept in `sandbox/`. Trajectories, the records of the agent's runs, are written under `runs/…` and can be opened in a Streamlit viewer. A FastAPI debug panel lets a developer exercise the tools by hand.

The code has a written companion, the computer-use best-practices guide at claude.com/blog/best-practices-for-computer-and-browser-use-with-claude. The guide and the repository are intended to be read side by side.